The Compliance API on Claude Platform on AWS is turned on in the Claude Console. Doing so takes both the Admin role and the `UpdateComplianceSettings` IAM action. After it is on, AWS credentials can be used to read the Compliance API's Activity Feed and to call the Safety Cases API, which is in beta.